Ravi administers Claude Code for a research lab that hosts plugins on its own GitLab server. He approved the repository's URL, yet a colleague who adds it pinned to the `production` branch is turned away.

`strictKnownMarketplaces`, the managed allowlist of plugin marketplace sources, permits an addition only when the source equals an entry exactly. The exceptions are `github` owner wildcards such as `acme-corp/*` and the regex-matched `hostPattern` and `pathPattern` entries. For the git-based types `github` and `git`, the comparison covers the optional fields too. The `repo` or `url` must be identical, and `ref` and `path` must each be identical or absent on both sides.

Ravi's entry had no `ref`, so the pinned source differed. He adds an entry that includes it:

```json
{ "source": "git", "url": "https://gitlab.example.com/tools/plugins.git", "ref": "production" }
```